SignNow is a plugin listed on the Claude marketplace that automates eSignature (electronic signature) workflows directly from Claude. It works through the SignNow MCP server, which connects Claude directly to the user's SignNow account. With that connection in place, the entire eSignature workflow can be managed through conversation with Claude.